At the end of a testing session, Lucía wants to be sure nothing is still holding her MCP servers open in the background. She has been scanning the process list and guessing.

The experimental `mcpdo` client in `@modelcontextprotocol/inspector` keeps its connections in a local background daemon called `mcpdod`, which it starts on demand. Two commands manage it:

```bash
mcpdo daemon status
mcpdo daemon stop
```

`daemon status` reports whether a daemon is running, along with its connections and its idle countdown. `daemon stop` closes every connection and stops the daemon. By default all shells share one daemon, so stopping it also ends connections she opened in other terminals. Lucía can instead disconnect each server and leave the rest alone, because the daemon exits by itself about a minute after its last connection closes.